**PHP newcomer here. What is `86400` doing in this Claude upload, and why is there a question mark before the arrow?**

```php
use Anthropic\Core\FileParam;

$temporary = $client->files->upload(
    file: FileParam::fromString($content, 'report.txt', contentType: 'text/plain'),
    expiresInSeconds: 86400,
);
echo $temporary->expiresAt?->format(DATE_ATOM), "\n";
```

The number is one day in seconds, so this Claude Files API file expires 24 hours after upload. The last line prints that expiry time from `expiresAt`, formatted with `DATE_ATOM`.

The `?->` operator calls `format()` only when `expiresAt` holds a value. That matters because `expiresAt` is `null` for a file with no expiry. The code uses `$client->files` with no beta header, which requires Anthropic PHP SDK 0.43.0 or later. After the day passes, messages that reference the file fail, but expiry does not guarantee deletion.